A hand-written wrapper is a custom tool that you define yourself for Claude Managed Agents (beta) when two wrapped MCP servers expose the same tool name. It is declared under a prefixed name and calls the server's original tool name. If a billing server and a shipping server both offer `search`, a wrapper named `billing_search` forwards to `search` on the billing server. The extra work is needed because custom tool names must be unique within the agent, and the prefix cannot be the reserved `mcp__` or `ant__`.